A two-model team is the cheapest useful shape of a Managed Agents multi-agent setup. One member is a frontier orchestrator that has no tools of its own, only a `multiagent` block listing the worker. The other is a cheap worker scoped to the web tools, so only the workers touch the open web, through web search and page fetch, while the orchestrator plans and synthesizes the final answer.